**Q: How did Montgomery County Food Bank get its driver overtime down, and by how much?**

The food bank reported that biweekly overtime for drivers and warehouse associates fell from 99 hours to 11. Overtime had built up because the food bank accepted every delivery time that partner agencies requested. Claude helped analyze routing, shift patterns and delivery requirements, and that analysis led the food bank to stagger start times so overtime no longer fell on the same few drivers. In the Claude customer case study, President and CEO Scott Burns credits the reduction in large part to the shift analysis that Claude supported.